An IT administrator at a home-services company keeps an inventory of everything staff add to Claude. A sales lead has requested a plugin for working with GoHighLevel contacts, and the administrator needs to record what it connects to and what comes inside it.

Contact Manager for GoHighLevel, made by MakeBox AI, has eight listed parts. One is a connector named Makebox Ghl, which connects to `mcp.makebox.ai`. The other seven are skills, each described with a job and a note on when to use it: `add-contacts`, `change-many-contacts`, `contact-card`, `fill-empty-fields`, `find-contacts`, `find-duplicates` and `more-gohighlevel-tools`. Six of the skills deal with contacts, while `more-gohighlevel-tools` handles the remaining parts of GoHighLevel. The inventory entry therefore needs one address and seven skill names.